A claims-automation developer named Fatima sees her log print brackets and braces where she expected a plain sentence. Her code treats the body of each incoming user message as a single string.

She is reading the beta Stream Events endpoint for a Claude Managed Agents session on Amazon Bedrock. In Anthropic's example `user.message` event, which represents a user message in the session conversation, `content` is an array of blocks:

```json
"content": [
  {
    "text": "Summarize claim 2291.",
    "type": "text"
  }
]
```

The text block is an object with two fields: `type`, set to `"text"`, and `text`, holding the words. Fatima fixes her logger by looping over the `content` array, checking for blocks whose `type` is `"text"`, and printing each one's `text` value. For the example event, that yields `Summarize claim 2291.`